**How many commands does Bling MCP have, and was token cost considered?**

It has 49, according to its listing in the Claude marketplace. The listing for Bling MCP, the Model Context Protocol connector that links a Bling ERP account to Claude, names "Token-Efficient Design" as one of its key capabilities. It describes "a curated set of 49 targeted commands" and states two design goals for that set: minimizing token usage and keeping AI sessions cost-effective. Both the count of 49 and the efficiency claim are the listing's own statements about how the plugin was designed.